**Letting the C# SDK drive the tool loop**

A C# application that wants tool calls executed and the request/response cycle handled for it supplies two things separately: the request parameters first, then the executable tools in their own list. Afterward it consumes messages with `await foreach (var message in runner)`. The Claude C# SDK method that accepts this pair is the beta `client.Beta.Messages.ToolRunner`. This call targets `Model.ClaudeOpus5_6`, using an existing `AnthropicClient` named `client` and a `BetaRunnableTool` named `calculateSumTool`.

```csharp
var runner = client.Beta.Messages.ToolRunner(
    new MessageCreateParams
    {
        Model = Model.ClaudeOpus5_6,
        MaxTokens = 1024,
        Messages = [new BetaUserMessageParam { Content = "What's 15 + 27?" }],
    },
    [calculateSumTool]
);

await foreach (var message in runner)
{
    Console.WriteLine(message);
}
```